The remote session endpoints of Anthropic's Compliance API return three kinds of Claude Enterprise sessions: Cowork sessions that run in the cloud, Claude Tag sessions started in Slack, and sessions in the new projects experience. Requests use a Compliance Access Key with the `read:compliance_user_data` scope. Coverage is stable for Cowork sessions, while coverage of Claude Tag and of the new projects experience is in beta.